A failed `local proxy` line in the output of `doctor`, the diagnostic command of the Claude Enterprise MCP tunnel client, leads first to the proxy's logs, whose error you match against the proxy errors. Docker Compose installs have one more thing to confirm: the proxy address must read `http://mcp-proxy:8080`. That address is stored as `proxy.url` in `config/tunnel-client.yaml`.